**Q: I came across `/analyze-bond-rv` while browsing a finance repo. What does it actually do?**

It runs a relative value analysis on one or more bonds, meaning an assessment of whether a bond looks rich or cheap. The command belongs to the partner-built LSEG Financial Analytics Plugin in the anthropics/financial-services GitHub repository. Its analysis combines four ingredients: pricing analytics for the bond, yield curve context, a decomposition of the credit spread, and rate shock scenarios. The command file describes itself as "Analyze a bond's relative value vs yield curves and credit spreads with scenario stress testing". It is one of the 8 workflows in the LSEG plugin, each of which chains several of LSEG's financial analytics MCP tools into a single analysis.